On Claude Opus 4.8 with `tool_choice` set to `auto`, a request can carry 615 tokens of fixed overhead: 290 for the tool use system prompt that the Claude API adds whenever a tool is present, plus 325 for one tool's definition. The 325-token figure applies to Claude 4.7 and later models and Claude Mythos Preview, while Claude 4.6 and earlier models add 244 input tokens. Large file contents, error messages and command outputs (stdout/stderr) use more tokens beyond that. The tool in question is the bash tool.